**Two hidden causes of a retry mismatch**

An extra beta and a stripped thinking block can each sit behind a mismatch error that seems to have no cause. Suppose an application adds one beta only when it retries a refused Claude request. The bodies look the same, yet the API can reject the token with the message that it uses for differing bodies. Sending identical betas both times addresses that, and the code should also be checked for removing thinking blocks. The match belongs to the fallback credit beta, `fallback-credit-2026-07-01`.